**Our router sends hard prompts to claude-opus-4-7 and easy ones to claude-sonnet-5. Can both be traced?**

*I'd also like to know how far the Opus and Sonnet coverage goes, in case we change the routing.*

Both models are supported by OpenTelemetry tracing in the Anthropic SDK, a feature with stable status. Seven Opus models are covered: `claude-opus-5-6`, `claude-opus-5-5`, `claude-opus-5`, `claude-opus-4-8`, `claude-opus-4-7`, `claude-opus-4-6` and `claude-opus-4-5-20251101`. On the Sonnet side there are four: `claude-sonnet-5-6`, `claude-sonnet-5-5`, `claude-sonnet-5` and `claude-sonnet-4-6`. Any routing change that stays within these eleven IDs keeps you on a supported model. The 4.5 Opus entry is the only one of the eleven whose ID carries a date suffix.